Setting `strict` or `cache_control` on a tool built on `BaseTool` in Ruby is handled by a feature that Anthropic added to its Ruby SDK on 2026-08-18. Those two settings are examples, and the feature covers other tool options as well. It is named `tool_options`, and it first shipped in version 1.63.0 of the Anthropic Ruby SDK.